`JSONRPCNotification` is the Model Context Protocol (MCP) 2026-07-28 type for a notification, a message that does not expect a response. Its required fields are `jsonrpc: "2.0"` and the string `method`, and it may also include a `params` object. The interface defines no `id` field, which is the structural difference from `JSONRPCRequest`, where `id` is required.

```typescript
interface JSONRPCNotification {
  method: string;
  params?: { [key: string]: any };
  jsonrpc: "2.0";
}
```